To avoid an unsupported beta header error, Claude Code 2.1.119 switched tool search off by default when running on Vertex AI. The feature was disabled as a default and was not removed, so a Vertex AI user who wants it can still opt in. The way to opt in is `ENABLE_TOOL_SEARCH`.